Every few weeks, the same GitHub account publishes another plugin repository that Kwame, a systems administrator at a retailer, doesn't want on company machines. His blocklist has grown to nine lines for that one owner, and he keeps checking for new ones.

Claude Code's `blockedMarketplaces` setting, which blocks sources of plugins for an organization, accepts an owner-wildcard form. Writing `"owner/*"` in a `github` entry blocks every marketplace repository under that GitHub owner. For an owner named `untrusted`, Kwame's `managed-settings.json` shrinks to:

```json
{
  "blockedMarketplaces": [
    { "source": "github", "repo": "untrusted/*" }
  ]
}
```

The wildcard form requires Claude Code v2.1.223 or later, so he should confirm the versions across his fleet. The key is valid only in managed settings, and Claude Code checks it on marketplace add and on plugin install, update, refresh and auto-update.